Dana runs a small landscaping business and keeps her customer billing in GoHighLevel. Every Friday she wants to know which clients still haven't paid, nudge the late ones, and log the cash her crew collected on site. She would like to handle all of it by asking Claude.

Invoices & Payments for GoHighLevel, a MakeBox plugin listed in the Claude plugin marketplace, is built for that kind of work. It lets a user see who owes them money in GoHighLevel and for how long. It sends invoices and payment reminders that the user approves first, sets up recurring invoices, checks what was paid, and records cash or bank payments. Dana can find it on its marketplace page and select "Add to Claude". Her invoices and reminders go out only after she has approved them.